Choosing how to connect Claude to a Model Context Protocol (MCP) server depends on where the server runs and what is needed from it. A local server, MCP prompts, MCP resources, or closer control of the connection all point to the beta MCP helpers in the Anthropic TypeScript SDK, such as `mcpTools` and `mcpMessages`. If the server is remote, reachable by URL, and wanted only for its tools, the Claude API's `mcp_servers` parameter is the fit, because with it Claude connects to the server directly.